An export in Claude Science packages an analysis so that you can hand it to a colleague. You get one by asking Claude to export the analysis. It contains four things: a summary, the notebook, the package list and the results. Your input data files are not part of the export.